**Q: My column headers sometimes turn into 2,024, which looks awful. How does the datapack-builder skill handle years so that doesn't happen?**

It has a rule for exactly this problem. Rule 4 of the datapack-builder skill in Anthropic's Investment Banking plugin says years go in text format or a custom format, which keeps Excel from inserting a comma and producing 2,024. The skill, which tells Claude how to build standardized financial workbooks, shows the intended display with these examples: 2020, 2021, 2022, 2023A, 2024E. Plain years such as 2022 and years with a letter suffix such as 2023A both appear among them.